### Google-managed data controls in the Anthropic PHP SDK

Google-managed data controls were added to the Anthropic PHP SDK (anthropic-sdk-php) in version 1.14.0, released on 2026-11-24. They arrived for two targets: Google Cloud projects and user profiles. Version 1.14.0 also added support for three compliance review objects, namely cases, notices and items. These three API features made up the feature list of that release.